**Q: In our `/claude-api hillclimb` model comparison, the test harness keeps rejecting one model's tool calls and never the other's. Doesn't that just prove it's the weaker model for tool use?**

It doesn't. A failure mode that only one model triggers, such as a tool-calling convention that your harness (the code that runs the eval) rejects from that model, is a harness bug. It confounds the comparison and is not a capability difference. Before quoting any gap between the models, classify the failures separately for each model, so that one-sided patterns like this one become visible. Then report the gap twice: once with the rejected attempts included and once without them. The reader can see how much of the difference comes from the harness.